**Q: When the cash-flow-snapshot skill finds problems in my forecast, does it list every one of them?**

No, it stops at five. The cash-flow-snapshot skill, part of Anthropic's small-business plugin in the knowledge-work-plugins repository, has a risk-flagging step that tells Claude to scan for two kinds of condition: those that push the low-band estimate (the pessimistic end of the forecast's confidence range) negative, and those that create a liquidity crunch. Each risk found gets a one-line flag. The list is then limited to the top 5 risks by severity, with the largest dollar impact first. If the scan turns up seven problems, the two with the smallest dollar impact are left off.